Anthropic's account recommendation for Enterprise Frontier Safeguards (EFS, beta) customer-owned storage on Amazon S3 has two parts. The cloud account should be dedicated, holding this bucket and nothing else in the way of buckets. It should also be an account that no other Anthropic organization has used for customer-owned storage. This is a recommendation, and you can also use an account that holds other buckets for the bucket that keeps a workspace's Sealed Safety Data.